**If several of our pipelines publish plugins through the Claude Enterprise Plugins API, how do we later tell which key made a given change?**

Query your organization's Compliance API Activity Feed, which records writes made through the Plugins API. Each one is attributed to the API key that sent it, shown as an `api_actor` that carries the key's `apikey_` ID. That same actor shows up in the `created_by` field of the plugins and versions the key creates, so you can match feed events against the resources.

Not every write request leaves a trace. If a write changes no field and no setting, the feed records nothing for it, so a missing event does not prove the request was never sent.